When `/tui fullscreen` in Claude Code answers with an explanation, leaves the renderer alone, and doesn't touch your saved `tui` setting, one cause is screen reader mode. Sessions in that mode are held to the classic renderer and can't move to fullscreen rendering, the CLI's research preview drawing mode. The only screen reader sessions that appear in fullscreen are background sessions you have attached to.